An app that needs to send requests to Claude in one team's workspace, or across more than one workspace of a Claude Console organization, uses the key type meant for calling Claude: a Developer API key. If the goal were instead to manage the organization itself, the fitting credential would be a Console Admin API key, which only admins create.